Grammar caching for structured outputs needs no setup on Claude Mythos Preview or on models numbered 5.5 or lower. The Claude API compiles a schema into a grammar and caches it automatically. The cached grammar lasts 24 hours, and that period is measured from the most recent request that used it. The moment of first compilation doesn't set the expiry, because each use starts the 24 hours again.